On Monday, Kwame started Claude Code through his team's launch script. On Tuesday he started it by hand with the same config directory, and Monday's transcripts and auto memory seemed to have vanished.

The script had set `CLAUDE_CODE_PROJECT_DIR_NAME`, which names the directory for transcripts and auto memory on Claude Code v2.1.234 or later. Kwame omitted it, so Claude Code read and wrote the directory with the name derived from the working directory again. The same value has to be set each time Claude Code starts with a given `CLAUDE_CONFIG_DIR`:

```bash
CLAUDE_CONFIG_DIR=/srv/tenant-a CLAUDE_CODE_PROJECT_DIR_NAME=work claude
```

His conversations are still reachable. Pressing `Ctrl+A` in the session picker, which `claude --resume` opens, lists the interactive sessions stored under the chosen name. Running `claude --resume <session-id>` resumes a session stored under either name, so both Monday's and Tuesday's work can be reopened.